An infrastructure developer at a travel booking startup wants one script that sets up Claude labeling from nothing: define a "squad" label, create projects, and make the label mandatory. He can't find endpoints for any of these steps.

The Claude Admin API for project tags (beta, header `ce-project-tags-2026-10-09`) can't create tag keys, which are the label names, and it can't create projects. An organization owner also handles these tasks on the claude.ai tags page, `https://claude.ai/admin-settings/tags`:

* Archiving or restoring a tag key
* Archiving or restoring a value on a tag key's list
* Switching a tag key between **Predefined values only** and **Any value**
* Making a tag key required on newly created projects
* Allowing a tag key on chats and sessions, or requiring it on new ones

His script starts once the keys and projects exist. It can then add values to a key's list and set tags on projects.